**Q: I administer Claude Code for our engineering org, and sandboxing is required on managed machines. What do I deploy, and what could go wrong?**

Put both keys in `managed-settings.json`:

```json
{
  "sandbox": {
    "enabled": true,
    "failIfUnavailable": true
  }
}
```

The first key turns on the Bash sandbox. The second makes Claude Code exit with an error at startup when the sandbox fails its check for platform support and dependencies.

Look at your fleet before rollout. On a platform the sandbox doesn't support, Claude Code doesn't start with this key on. The sandbox runs on macOS, Linux, and WSL2, so Windows computers need a rollout decision. In an Anthropic-hosted environment, Claude Code can still start and run commands unsandboxed.

`sandbox.failIfUnavailable` isn't restricted to managed settings. It can go in any settings file, with limits on project and local settings.